**Unfinished Claude Tag setup**

An organization can have Claude present in a Slack channel while its Claude admin still hasn't completed Claude Tag setup. In that state, an `@Claude` mention produces a notice in place of a normal answer. Report it to the person who manages the organization's claude.ai account, since finishing setup is that admin's job. You can recognize the case by the notice's opening words: "Claude isn't on in this channel yet".